**Clicking, picking and supplying content**

People using a meeting recap built on Claude get a summary back, but the directions that produced it were written by you, the developer. Their role in such a product stops at clicking a button, choosing an option, or providing content. Claude Platform calls this situation limited instructions. As long as the product enforces it, an offering with limited instructions is non-promptable, in contrast to a promptable offering where both instructions and output are open-ended.